**You need the output of a session that has already ended**

Suppose a session finished, its sandbox has to be stopped by hand, and you still want the files it produced. On self-hosted Claude Managed Agents the stop can delete those files, and on Kubernetes `/workspace` can vanish along with a `Terminating` pod. Copying the session's files first is the option to weigh, and its cost is that the sandbox's code stays active during the copy. The stop also loses any memory edits that the worker has yet to upload.